Tribe AI, a startup that builds AI products and agents for large enterprises, had two growth expectations for the year in which Anthropic's customer case study appeared. It expected its enterprise business to grow sixfold and its team to grow fivefold. According to the case study, Claude was helping the company scale while preserving the speed of a much smaller team.